**Q: I've heard that an automated agent can tag Claude in Slack, not only a human. Is that right, and what is this feature called?**

That's right, and it's called Claude Tag. Claude Tag is Claude set up as a member of a Slack workspace. Anyone in a channel that it has joined, whether a person or an agent, can tag @Claude with a request. Claude picks the request up and works on it in the thread. Shahboz Ibragimov, a business development representative on Anthropic's Japan team whose own agents tag Claude this way, wrote on October 16, 2026 that once Claude Tag is configured in a workspace there is nothing new to learn: "You tag Claude the way you would a colleague."